Your Ruby app on Linux returns a 401 from the Claude API minutes after you signed in with `ant auth login`, and `XDG_CONFIG_HOME` is set in your shell. The Ruby SDK is reading `~/.config/anthropic/`, while the Anthropic CLI saved the profile in `$XDG_CONFIG_HOME/anthropic`. A folder mismatch like this can also surface as a credential error. To line the two up, run `ant auth status`, copy the path shown as `Config dir`, and assign that path to `ANTHROPIC_CONFIG_DIR`.